**Action-blocking hooks and Claude Desktop SSH sessions**

An action-blocking hook that ships inside a plugin isn't guaranteed to run in a Claude Desktop SSH session. Desktop can omit a plugin's hooks when it copies the plugin to the remote machine, for example when either machine runs Windows, and omitted hooks don't run. If your organization relies on a hook to block actions, ask your administrator to define the hook on the remote machine. Installing the plugin there yourself is a route for other plugins, not for one whose hook your organization relies on for blocking.